**Q: Our GitHub Enterprise Server host is on the Claude Code allowlist through `hostPattern`. Anything on the allowlist is exempt from `allowManagedPermissionRulesOnly`, isn't it?**

No, a pattern match doesn't grant the exemption. In Claude Code v2.1.284 or later, a marketplace in managed settings is exempt in two cases: it is declared in `extraKnownMarketplaces`, or it is matched by a `strictKnownMarketplaces` entry other than a `hostPattern` or `pathPattern` entry. The exemption covers `allowed-tools`, the frontmatter field where a plugin's skills and commands pre-approve tools. With only a `hostPattern` match, developers can still get permission prompts for those tools, so declare each marketplace you want exempted in managed `extraKnownMarketplaces`. Entries that an embedding host supplies as parent settings don't count toward the exemption.